The single server behind a small bookshop's newsletter agent holds an Anthropic API key that every script on it can read, and separating them isn't feasible yet. Mailing 9,000 subscribers must still wait for the owner's yes.

In Claude Managed Agents (beta sessions API), a custom tool call with `evaluated_permission` of `ask` waits for a `user.tool_confirmation`. The TypeScript reference custom tool loop accepts the first processed one from any sender, so a script using an API key, a Claude API access token or a self-hosted worker's cloud credentials could approve itself. Isolating those credentials is the first choice. Failing that, the client records the owner's answer before sending it, here with a developer-written `recordAnswer`:

```typescript
const approved = await approvedByUser(call.name, call.input, signal);
await recordAnswer(call.id, approved);
await client.beta.sessions.events.send(session.id, {
  events: [{ type: "user.tool_confirmation", tool_use_id: call.id, result: approved ? "allow" : "deny" }],
});
```

The `ask` call then runs only if that record allows it.